**Headers and body for adding a grant to a vault**

Read access to a ticketing MCP server is described by this JSON body:

```json
{"display_name": "Tickets", "auth": {"type": "wag", "mcp_server_url": "https://mcp.example.com/tickets", "scope": "tickets:read"}}
```

It travels with `anthropic-version: 2026-10-21`, `anthropic-beta: managed-agents-2026-04-01,self-hosted-2026-12-01` and `x-api-key`. Callers on single sign-on swap that last header for `Authorization: Bearer <token>`. No other request in the agent access steps requires `self-hosted-2026-12-01`. Posting the body to `$ANTHROPIC_BASE_URL/v1/vaults/{vault_id}/credentials` produces a `wag` credential, the vault credential for workload authorization grants, a beta feature of self-hosted Claude Managed Agents.